**Can I delete the 2025 web search class now?**

*Cleaning up our Java repo. We have a newer-dated Claude web search class available, so the old one is dead code, right?*

That depends on which models and platforms you call. The Anthropic Java SDK has two web search classes with different targets.

`WebSearchTool20260318` is the non-beta variant with dynamic filtering. It is meant for Claude 4.6 and later models, including Fable and Mythos, and it is imported from `com.anthropic.models.messages`.

`WebSearchTool20250305` remains the class to use in three cases: older Claude models, Vertex, and Foundry deployments hosted on Azure. If any code path targets a model from before Claude 4.6 or runs on either of those platforms, keep the 2025 class for that path.